Developers working in Claude Code, CodeRabbit, JetBrains, Junie, Resolve AI, or Warp already have access to built-in knowledge about writing Claude API code, such as which parameters change between model generations. Anthropic listed these six tools in its announcement of wider availability. What they have in common is the claude-api skill, which is already in each of them.